The cold-start-interview skill, part of the ai-governance-legal plugin in anthropics/claude-for-legal, has Claude show a summary after the practice profile is written and point the user to one part of it. The scripted wording is: "Here's what I heard. The use case registry is the part to check hardest — did I capture your red lines correctly? Those drive the triage skill." Red lines are the automatic nos for AI use cases, regardless of framing.